Problems on the machine can keep Claude Code from starting, and the TypeScript Agent SDK (v0.3.274 or later) identifies them in the result's `startup_failure_reason` field. A Windows machine with no shell tool, because Git Bash is absent and PowerShell is absent or disabled through `CLAUDE_CODE_USE_POWERSHELL_TOOL`, gives `shell_tool_missing`. A deleted, moved or unreadable working directory gives `cwd_unavailable`. An incomplete URL in a proxy setting is `proxy_invalid`. A per-user temporary directory that is unsafe or can't be created is `temp_dir_unusable`. Running a Claude Code version older than Anthropic's required minimum is `cli_version_too_old`.